A developer inherits a spreadsheet-cleanup agent built on the Claude API with the Python SDK. In the request code he finds a dated string that he doesn't recognize, and he wonders whether it is leftover clutter that he can delete:

```python
betas=["task-budgets-2026-03-13"],
```

That string is a beta header. Beta headers give access to experimental features and new model capabilities before they become part of the standard Claude API.

This particular header is the one required for task budgets, a beta Messages API feature on select models. A task budget tells Claude how many tokens it has for a full agentic loop, and Claude uses a running countdown to prioritize work and finish gracefully. If the agent's requests set `output_config.task_budget`, the header has to stay, because task budgets are still in beta and require it.